Earlier reasoning can disappear silently on a self-hosted Claude Managed Agents server. It happens to models that omit thinking text by default when the server doesn't send the `thinking.block_binding` field and the `thinking-binding-controls-2026-08-01` beta, which is the default with the `gateway` provider. If the gateway forwards both, enable them. The opposite problem is a provider or gateway that refuses the field or the beta. The server handles certain refusals by retrying without the two, and the turn survives, but if turns do fail, disable them. The setting to change in either direction is `inference.thinking_binding`.